**Reporting when no connector has the data**

Many owners run scattered tools with no clean connector, so a metric may have to come from a file. Claude says what it needs, for example "Export your sales report for the period and drop it here." It reads the CSV or XLSX header and matches columns to the report's metrics. If something is absent, it says exactly what: "there's no cost column, so I can't compute margin". The mapping is saved for reuse, and the usual summary and workbook are delivered. The report-builder skill in Anthropic's Small Business plugin calls this the uploaded-file path and treats it as first-class.